Testing a connection, getting domains, getting a user and getting the current time each have a named tool in a Claude marketplace plugin described as "Data & AI observability". The names are `testConnection`, `getDomains`, `getUser` and `getCurrentTime`. They are the final four of the 24 tools listed for the Monte Carlo MCP server, where MCP means Model Context Protocol.